**The `anthropic-org-<ORGANIZATION_UUID>=true` tag**

`anthropic-org-<ORGANIZATION_UUID>=true` is the organization tag that an Azure Key Vault key must carry to serve as a customer-managed encryption key (CMEK) for Claude Platform or Claude Enterprise. The placeholder stands for your Anthropic organization ID in lowercase, which is the UUID without the `org_` prefix. Verification fails when the tag is absent. A key that you already have can take the place of a new one, provided that its type is supported and the tag is added.